# How to check a change before asking for review in anthropic-sdk-typescript

`CLAUDE.md`, the contributor guide of the anthropics/anthropic-sdk-typescript repository (the TypeScript SDK for the Claude API), sets out what to do between finishing a change and requesting review.

**1. Find the target branch.** Pull requests go to the repository's default branch. In the public repository that branch is `main`. Anywhere else, look the name up instead of assuming it:

```sh
gh repo view --json defaultBranchRef
```

**2. Run what CI runs.** Continuous integration uses two scripts, so run both before you push:

```sh
./scripts/lint
./scripts/test
```

While you work, calling the tools behind these scripts directly is fine for a quick, targeted check. A default run never calls a real endpoint, and any test that does is skipped unless an environment variable turns it on.

**3. Know where the test API comes from.** Where `./scripts/mock` exists, `./scripts/test` starts a mock API server on port 4010. It skips that step when a server is already up or when `TEST_API_BASE_URL` is set. The mock server needs Node. To start it yourself and leave it in the background, run:

```sh
./scripts/mock --daemon
```

It serves `scripts/mock-spec.json.gz` unless you pass a spec path or URL.

**4. Fix complaints instead of hiding them.** The guide says to silence a checker rarely, since a suppression usually means the code is doing something wrong. Repair the code or its types first. A suppression that stays must name its rule and have an obvious reason. The same caution applies to going around the type system, which is occasionally necessary but usually a sign that something should be restructured.

**5. Rebase.** Move your branch onto the current base before you ask for review, because a stale base appears in the PR as unrelated changed files.